**What is the Bondery plugin I saw in the Claude marketplace?**

Bondery is a plugin listed in the Claude marketplace at claude.com/marketplace/plugins/bondery. Its listing calls it "a personal relationship manager (PRM) for the people who matter." The listing names four uses: briefing yourself before a meeting, getting to know someone, saving a conversation, and knowing who to reach out to. In practice that covers both looking things up about the people in your life and adding new information about them after you talk. The listing page has an "Add to Claude" button for installing it.